Every single run in a skill-creator benchmark gets its own record. A numeric `eval_id` identifies the eval, and a readable `eval_name` becomes the section header in the viewer. The record also states its `configuration`, its integer `run_number` (1, 2, 3...) and a nested `result` object; the example schema additionally shows `expectations` (`text`, `passed`, `evidence`) and `notes` per run. These records make up the `runs[]` array of `benchmark.json`, as defined for skill-creator in the anthropics/claude-plugins-official repository.

```json
"eval_id": 1,
"eval_name": "Ocean",
"configuration": "with_skill",
"run_number": 1,
```